The setup checklist at a craft supplies marketplace has one open item: join the company's claude.ai test workspace and its API test account so that one Compliance API test suite covers both. The developer searches Claude Console for a setting and finds nothing.

Linking happens in claude.ai, and the primary owner of the Claude Enterprise organization does it. That person opens **Organization settings**, goes to the Organization and access page at `claude.ai/admin-settings/organization`, and uses **Merge organizations** to place the Claude Enterprise and Claude Console organizations under a shared parent.

**Merge organizations** appears only when the organization has a parent organization and a verified domain. Verification is the **Verify your domain(s)** step of single sign-on (SSO) setup. It stays hidden for a hybrid deployment, and also when the parent organization is enrolled in Centralized Management.